Dario builds a seating chart for wedding planners as an MCP App. He runs the server on his laptop, lists it in the Claude Desktop configuration file, and sees the chart render. When he asks Claude to move a guest to table four, nothing on screen changes.

The feature he is building is an app tool: a tool registered in a view (one rendered instance of the app's UI in Claude) that lets Claude change what the app shows. Claude calls these tools only when the view comes from a remote connector. It doesn't call the tools of a view from a local server, such as one in the Claude Desktop configuration file.

Dario should add his server to Claude as a custom connector, so that the view comes from a remote connector, and test it on the web. App tools also aren't available in every organization or conversation.